**Why would interest expense trigger a circular reference in my LBO spreadsheet, and what does the lbo-model skill do about it?**

Anthropic's lbo-model skill explains that interest can become circular, meaning a formula ends up depending on its own result, when it references balances that cash flows affect. The chain in a leveraged buyout (LBO) model runs Interest → Cash Flow → Paydown → Ending Balance. Should the interest formula use the ending balance, the last link feeds back into the first and the calculation circles. The skill's fix is to calculate interest on the Beginning Balance. It rules out both the average balance and the ending balance for this purpose.